**How agency staff get access to Claude**

An employee at a government agency asks whether they should sign up for Claude on their own. If the agency's administrators have set up access, no account creation is needed from that employee. Those administrators manage Claude for the agency with tenant, organization, seat, and credit administration, all part of the offering named Claude for Government.